A chess-training site lets Claude order deep engine analyses through a custom tool, and the developer keeps one `is_done` boolean per reply. The flag can't say whether a reply came immediately or minutes later.

Async tools on the Claude Messages API, which let an application answer a slow call right away and send the outcome later, name four kinds of result in two pairs. One pair covers timing: the first result sits in the `user` message right after the call, and a late result is any later one for the same call. The other pair covers whether the call ends: a running result is a `tool_result` block with `status: "running"` and leaves it open, while a final result is any other `tool_result` block and ends it.

The developer therefore records two properties per reply. Claude Opus 4.8 and newer models support the feature, without a beta header of its own.